`.mcp.json` is the project-scope file that defines MCP (Model Context Protocol) servers for Claude Code. Claude Code reads it at session start, so an edit has no effect on a session that's already running. Exit and restart after changing the file. Malformed entries are skipped. If a server is still absent after the restart, run this from the shell and look for a parse warning, which names the offending field:

```bash
claude mcp list
```